Defining `anthropic.access` (or another scope) on an Okta custom authorization server does not finish the job for Workload Identity Federation with the Claude API. The server must also state that the service app is allowed to request that scope. Okta expresses the permission as a rule, and at least one such rule has to exist. The rule lives inside an access policy created on the same custom authorization server.